**How large a dynamic workflow run can get**

A dynamic workflow run in self-hosted Claude Managed Agents 0.20.0 can start up to 1,000 agents. Runs don't always begin with a request from you: an agent whose `multiagent` type is `multiagent_20261001` can start one without being asked. Workflows are on by default in this release. If you leave them on, limit what a run spends.